Helen's small agency has built web pages with embedded Zoom meetings before. Her new client, a city parks office, holds its meetings on the government edition of Zoom, and she wants to know what changes in her project setup.

The zoom-meeting-sdk-web skill, in the partner-built Zoom plugin at anthropics/knowledge-work-plugins, gives two ways to use the Zoom Meeting SDK for Web with Zoom for Government (ZFG).

The first is to install the ZFG-specific npm package. The skill's example pins this version:

```json
{
  "dependencies": {
    "@zoom/meetingsdk": "3.11.2-zfg"
  }
}
```

The second is to configure the ZFG endpoints manually. That means passing `webEndpoint: 'www.zoomgov.com'` at initialization and pointing the SDK's libraries at `source.zoomgov.com`. The exact calls differ between Client View, the full-page option, and Component View, the embeddable one. Helen can pick either route.